**Comparison: what the Ideals listing promises and which tools it names**

The marketplace listing for Ideals, a plugin for Claude, describes the product in two ways: a prose description and a list of tools. The prose says that an Ideals data room can be run from Claude by natural conversation, with no need to switch tools and with "no compromises on security," in the listing's words. It mentions building project structures, managing users, searching and summarising documents, tracking project activity, and more.

The table sets three of those advertised abilities, plus the open-ended "and more," beside listed tools whose names relate to them. The pairing is by name.

| Wording in the description | Listed tools with related names |
|---|---|
| "build project structures" | `create_project` |
| "manage users" | `add_users_to_project`, `delete_users`, `create_group`, `delete_groups`, `get_group_details` |
| "track project activity" | `get_activity_logs`, `export_activity_logs` |
| "and more" | `ask_question`, `answer_question`, `close_project`, `cancel_closure_schedule`, `get_corporate_accounts`, `get_current_user`, `get_attributes` |

User management in the Ideals plugin reaches beyond individual people, since three of the five tools in that row are named for groups. Activity logs have both a "get" tool and an "export" tool. Questions also come as a pair, with one tool named for asking and another for answering.